**Fewest API calls to launch an outcome-driven session on an existing agent?**

One. With Claude Managed Agents you can put a single `user.define_outcome` event in the `initial_events` array of the session create request (`client.beta.sessions.create` in the Python SDK). That replaces the two-step pattern of creating the session and then sending the outcome event separately.

Two conditions apply. The event must include a `rubric`, and the array may contain only one `user.define_outcome`. Breaking either rule returns 400 and creates no session. Since the array is non-empty, the agent loop starts in the same call and the session is created directly in `running`, so check `status` on the create response to confirm that work began.